A customer-support chat widget shows Claude's answer as it is written and also saves the full reply to the ticket history. Its developer has hand-written code that sorts stream events and glues the pieces back together.

The Anthropic TypeScript SDK has a streaming helper, `client.messages.stream(...)`, that replaces this code. It provides event handlers and accumulation, meaning that it builds up the final message object. Chain `.on("text", ...)` to handle text as it arrives, then await `finalMessage()` for the complete message:

```typescript
const anthropic = new Anthropic();

const stream = anthropic.messages
  .stream({
    model: "claude-opus-5-6",
    max_tokens: 1024,
    messages: [{ role: "user", content: "How do I write a good refund request?" }]
  })
  .on("text", (text) => {
    console.log(text);
  });

const message = await stream.finalMessage();
console.log(message);
```

The `"text"` handler is where the widget's live display gets fed, and `message` is what goes into the ticket history.